Two options are open when people outside your company use your Claude-based product but none of your products lets them prompt the model for open-ended responses. To run supported Covered Models, the ones that require data retention, under Legacy zero data retention in that product, you can accept separate terms that the Verification Portal offers after your Enterprise Frontier Safeguards (beta) approval. You can also ask your account team or Anthropic support for the same access without the terms. Having a promptable offering closes that second route.